**Q: I'm new to reviewing AI vendor contracts. Which clause do people overlook most often, according to Anthropic's legal plugin?**

The training-on-data clause, which governs whether the vendor may use your inputs to train or improve its models. The `vendor-ai-review` skill, part of the `ai-governance-legal` plugin in Anthropic's claude-for-legal GitHub repository, calls it "the one most people miss." The skill also describes it as almost always the most important term for any company with confidential or sensitive data. Its standard of proof is strict: the vendor's position "must be confirmed in writing, not assumed from reputation or prior experience." A vendor's good name, or what you remember from an earlier deal with that vendor, does not count as confirmation under the skill.